**Q: `mcpdo tools/list` works fine when I type it in my terminal, but the same line errors out in my script. Is this a bug?**

It's deliberate. When you omit the connection name, `mcpdo`, the experimental MCP client in `@modelcontextprotocol/inspector`, falls back to the most recently used connection only on an interactive TTY. In a script or an agent, where stdin is not a TTY, an unqualified command is an error. This stops a background job from acting on whichever server you happened to use last.

Name the connection in your script:

```bash
mcpdo @my-server tools/list
```

If you want the fallback in a script anyway, set `MCP_ALLOW_DEFAULT_CONNECTION=1`.